A weather-gear retailer buys all its model access through Google Cloud. Its developer likes a Python sample in which Claude browses competitors' product pages, but the sample starts with `client = Anthropic()`, which calls the Claude API.

The browser and computer toolsets in the Python and TypeScript SDKs, which let Claude operate a developer-supplied browser or desktop, are not limited to that platform. They are in beta on each of these:

- Claude API
- Amazon Bedrock
- Claude Platform on AWS
- Claude Models on Google Cloud (Anthropic managed)
- Claude Models on Google Cloud (Google managed)
- Microsoft Foundry

To adapt the sample, the developer creates the SDK client for the retailer's platform in place of `Anthropic()`. Each platform's page in Anthropic's docs shows its client. Both Google Cloud variants are listed, so either arrangement qualifies.